# Reply to a colleague: "Do I need one detach call per storage field?"

Hi Tomás,

One call per workspace is enough. With Enterprise Frontier Safeguards (EFS, in beta), two fields in a workspace's `inference_data_privacy` can name our customer-owned bucket on Google Cloud: `safeguards_storage` and `transcripts_storage`. To detach, set whichever ones name the bucket to `{"type": "internal"}`. A request that sets only `safeguards_storage` covers only that field. Both name the bucket in your workspace, so the Python SDK call to the Admin API includes both, under the `efs-2026-10-01` beta:

```python
import anthropic

client = anthropic.Anthropic()

workspace = client.beta.organization.workspaces.update(
    "wrkspc_01AbCdEfGhJkLmNpQrStUvWx",
    inference_data_privacy={
        "safeguards_storage": {"type": "internal"},
        "transcripts_storage": {"type": "internal"},
        "human_review": {"type": "enabled"},
    },
    betas=["efs-2026-10-01"],
)

privacy = workspace.inference_data_privacy
if privacy and privacy.safeguards_storage:
    print(f"safeguards_storage: {privacy.safeguards_storage.type}")
```

Leave `human_review` in, since Anthropic can refuse a detach that leaves Anthropic Human Review off.

Please hold the call until the workspace's open Safety Cases have been answered and have closed. If we remove the bucket first, Anthropic might not read our response file.

Once the last workspace is detached, the bucket's status becomes `draining`. Don't treat that as proof that writes have ended, because it can show early and has no end date. Send test requests with no sensitive data from each workspace, then repeat this command until no new objects arrive:

```bash
gcloud storage ls --recursive --long gs://acme-claude-retention/8a3f2c1e-5b7d-4e9a-a1c6-2f4e8d0b7c35/safeguards-data/slab/
```

Maren